An IT director keeps logs from many systems in separate places and wants fewer, more useful warnings and quicker fixes when something goes wrong. He asks what Panther, a security monitoring platform for the cloud, actually lets a customer do. Anthropic's Panther case study lists what Panther enables by working with Anthropic and AWS. Customers can create trusted, tailored security alerts with low latency. They can normalize their logs and centralize them in a security data lake, a single store for that data. AI analysis identifies and prioritizes the critical security signals. Customers can also decrease mean time to resolution, the average time it takes to close a security incident. Panther's AI capabilities are powered by Claude in Amazon Bedrock.